Writing the encoding marker in capitals stops an MCP server from decoding a header value. A client that sends `=?BASE64?SGVsbG8=?=` over the Streamable HTTP transport gets its value handled literally, character for character, whereas `=?base64?SGVsbG8=?=` would be decoded to `"Hello"`. The only difference is the case of the prefix. SEP-2243, the Model Context Protocol header proposal created on 2026-02-04 and now Final, covers this as its "Non-lowercase prefix" conformance case.